**Workspace management tools on Claude Platform on AWS**

The AWS Console **Workspaces** page, the Admin API workspace endpoints, and the Claude Console **Workspaces** page each manage workspaces on Claude Platform on AWS. All three let you create an additional workspace, rename one, or archive one. A workspace is the region-bound target of inference and resource requests. In the Claude Console, these three operations come with the Admin role.